Spend controls for risk detection in self-hosted Claude Managed Agents come as a pair. The first is the agents setting: an administrator decides which agents have their sessions reviewed and can select fewer of them. The second is the daily limit, under which checks stop at $2,000 USD of spend, counted at list prices. One shapes what gets reviewed, and the other sets a ceiling for the day.